With a Criminal Law outline finally complete, a student wants to turn it into something he can quiz himself on without typing out dozens of questions. The `--generate` mode of the flashcards skill, in the law-student plugin from anthropics/claude-for-legal, creates the cards from three inputs.

The first is the subject, given as a class name or topic. The second is the material to draw on: an outline path, notes, or the instruction to use the existing outline recorded in the plugin's `CLAUDE.md` profile file. The third is optional, a target number of cards, which defaults to 10-20 per session.

The finished cards are written to a file for that subject:

```
~/.claude/plugins/config/claude-for-legal/law-student/flashcards/[subject]/cards.md
```